`version` is an optional field on UpdateAgent (`POST /v1/agents/{agent_id}`), the call that changes a saved agent configuration in the Claude Managed Agents beta. Supplying a value of 1 or greater turns on optimistic concurrency: the update is conditional on the version matching, and a mismatch returns HTTP 409. Omitting `version` makes the update unconditional, and the last write wins.